**Can we get Claude for Manufacturing yet, and which plans does it run on?**

Yes. Anthropic announced in the Claude changelog that Claude for Manufacturing is now available, and it can be installed on Claude's Team and Enterprise plans. Those are the two account types the announcement names. Claude for Manufacturing is delivered as a plugin, and the changelog files it under the Operations department. Once installed on a Team or Enterprise account, the plugin drafts quotes, quality reports and supplier requests from the systems a company already runs, using 17 skills and four connectors.